No server pod from the new release should remain when the old server chart of self-hosted Claude Managed Agents is deployed on Kubernetes. To get there, after the dispatchers and sandbox pods are down, scale the server's Deployment to zero replicas and wait for its pods to go:

```bash
kubectl -n cma-server scale deployment/$server --replicas=0
kubectl -n cma-server wait --for=delete pod -l anthropic.com/role=server --timeout=90s
```

The shell variable `$server` must already hold the Deployment's name, and the pods are matched by the label `anthropic.com/role=server`.